**`gateway.config` in the MCP tunnel chart values**

`gateway.config` holds the proxy settings of a Claude Enterprise MCP tunnel deployed with Helm, Argo CD, or `kubectl apply`. Routes sit beneath it:

```yaml
gateway:
  config:
    routes:
      docs: http://docs-mcp.example.corp:8080
```

One related value lives at the top level instead: `networkPolicy.egress.mcpServers`, which must include the server whenever the Helm chart's egress policy is on. Its first entry ends the default rule that allows all pods in the release's namespace. If the list is empty, add your other servers along with the new one.